**Q: I administer Claude for my organization and we're comparing plans. We'd like to decide for ourselves how long our data is kept. Which plan should I be looking at?**

Look at the Claude Enterprise plan. Customers on Enterprise can set custom retention timelines for their organization's data, meaning that the organization chooses the retention period that applies to its data.

This sits alongside the behavior that Team and Enterprise plans share. On both, prompts and conversations are maintained in the product so that people can see their conversation history, and users can delete chats to remove them from that visible history. Anthropic also retains data in its backend systems. Custom retention timelines are the additional option that is offered to Enterprise plan customers.